`claudeCodeProcessWrapperEnabled` set to `true` on the device is one of two requirements for using Claude Desktop's `/resume` on an SSH host with a corporate launcher, which starts Claude Code there. The other is naming the launcher in the host's Claude Code managed settings. On Amazon Bedrock, `/resume` isn't available with a launcher that isn't named in those settings and locates Claude Code itself.